Twenty-five thousand new signups in a single 24-hour period is the launch result that Anthropic reports in one of its customer case studies. The count covers the first day after the release of AI-powered features on Lex, the writing platform founded by Nathan Baschez, which relies on Claude to give writers assistance with their work.